Slides for a meetup talk about a bicycle repair chatbot say that an early prototype ran on a Claude 4 model. The speaker wants a footnote to Anthropic's official description, but every address she has tried to construct includes a family name and a decimal version.

The document she needs is named for the generation. The Claude 4 System Card gives detailed documentation of the Claude 4 models, and its address is https://www.anthropic.com/claude-4-system-card, with no "opus" or "sonnet" in the path. A system card is Anthropic's detailed document on a model or group of models. Claude Opus 4.1 and Claude Sonnet 4.5, among others, have separate cards, so the footnote for the Claude 4 prototype should use this address. It is also listed at https://platform.claude.com/docs/en/resources/overview.